A backend developer has a script that needs a graphics card to run, a data file to upload first, and a service to redeploy once the results look right. He uses Modal and wonders how much of that chain Claude could carry out for him.

With the Modal connector from the Claude marketplace, Claude can handle each of those steps. It can run code on GPUs and on CPUs, so the script can go to a GPU. It can move files in and out of Modal Volumes, which covers both the upload and fetching the output afterward. It can deploy and update apps, which covers the redeploy. The connector also lets Claude start Modal Sandboxes and build images. Claude performs these actions in his Modal workspace directly.